**Is there a whole-session cache summary in Claude Code, or only per-turn numbers?**

There is one: run `/usage`. Once the main conversation has had its first response, Claude Code adds a `Prompt cache (main)` line to the Session block. That line reports the session's hit ratio, its miss count, and whether the prompt cache is warm right now. Before that first response, the line isn't there yet.

If you would rather keep those figures on screen, a status line script can read the same numbers from the `prompt_cache` object. The `/usage` line and the `prompt_cache` object both require Claude Code v2.1.251 or later, so check your version if neither appears.